**Two problems harder than execution**

Fitting agents to the workflow that marketers already run is one problem, and engineering a harness (the system around the model that runs the agent) able to clear the enterprise quality bar is another. Both surface when agents are shipped into a specialized professional workflow such as content marketing, and both are harder than execution, which Claude solved. That is the position stated in the description of the Code w/ Claude 2026 session by AirOps, titled "How AirOps chases friction to build AI products with Claude."